**Q: I keep mixing up the beta names for system messages inside `messages` on the Claude API. Is it one flag or several?**

Plain mid-conversation `role: "system"` messages need no beta header on the models that support them (Claude Sonnet 5 does not). Two independent betas extend them:

- `mid-conversation-system-clear-at-2026-08-21` enables `clear_at: "next_user_message"`, which makes a reminder render for one turn only. It covers the same models and platforms as mid-conversation system messages.
- `mid-conversation-output-config-2026-07-01` enables `output_config` on a system message with `content: []`, which changes effort for later turns. It has its own list: Claude Opus 5, 5.5 and 5.6, Sonnet 5.5 and 5.6, Fable 5.1 and 5.2, Mythos 5.1 and 5.2, and Haiku 5.5 with thinking on, subject to platform.